**`startup()` in the TypeScript Agent SDK**

`startup()` pre-warms the Claude Code CLI subprocess that the TypeScript Agent SDK (`@anthropic-ai/claude-agent-sdk`) runs. It spawns the process and completes the initialize handshake before any prompt is available. The call yields a `WarmQuery` handle, which accepts a prompt later and writes it to the process that is already waiting. As a result, the first query doesn't pay the cost of subprocess spawn and initialization inline. When the session's working directory isn't known yet, `prewarm()` is the function to use instead.

```typescript
import { startup } from "@anthropic-ai/claude-agent-sdk";

const warm = await startup();
```